`/process-doc` is the slash command that invokes the process-doc skill in Anthropic's Operations plugin, from the repository anthropics/knowledge-work-plugins. Its usage is:

```
/process-doc $ARGUMENTS
```

The argument is a process name or a description of the process. The skill's front matter declares this with the following argument hint:

```
argument-hint: "<process name or description>"
```

The command documents that process as a standard operating procedure (SOP).